`client.messages().create(params)` is the Anthropic Java SDK call that submits a request to Claude's Messages API and returns a `Message`. Its argument is a `MessageCreateParams` object made with a builder. In the example, `.model(...)` selects `claude-opus-5-6` through the constant `Model.CLAUDE_OPUS_5_6`, `.maxTokens(1000)` sets the max tokens value, `.addUserMessage(...)` supplies the user's text, and `.build()` finishes the object.

```java
var client = AnthropicOkHttpClient.fromEnv();

var params = MessageCreateParams.builder()
    .model(Model.CLAUDE_OPUS_5_6)
    .maxTokens(1000)
    .addUserMessage("Suggest three names for a hiking newsletter.")
    .build();

Message message = client.messages().create(params);
```